**Our company has a parent Claude Enterprise organization with several linked ones underneath. Can a single key read plugin versions from a child organization?**

Yes, with the right kind of key. On List Plugin Versions in Anthropic's Plugins API, you need a `read:org_audit` or `read:compliance_org_data` key that was created for all of the parent organization's linked organizations (the `read:compliance_org_data` scope works only while the Compliance API is enabled). With such a key, the `organization_id` query parameter names a child organization to read in place of the organization the key was created in. Either the organization's UUID or its `org_`-prefixed ID works as the value:

```bash
curl "https://api.anthropic.com/v1/organizations/plugins/$PLUGIN_ID/versions?organization_id=$ORG_ID" \
    -H 'anthropic-version: 2026-10-21' \
    -H "Authorization: Bearer $ANTHROPIC_API_KEY"
```